A greenhouse control panel lists each action that its agent has pending, such as opening vents. Some entries linger after the work was abandoned, and the developer clears them with a timer.

Claude Managed Agents (beta) gives a direct signal in sessions with async tools. The server closes a call by writing a result with `is_error` set to `true` (`isError` in Java and PHP, `IsError` in C# and Go). Three event types can carry it:

| Tool | Event |
| --- | --- |
| Built-in | `agent.tool_result` |
| MCP | `agent.mcp_tool_result` |
| The agent's custom tool | `user.custom_tool_result` |

The panel should clear an entry when its result arrives, and it must watch `user.custom_tool_result` even though the server wrote it. If a grower answers a closed call anyway, the call is unaffected, though the thread can still go `running` and then idle again.